A session can show up in the Claude Enterprise Compliance API's remote session list and still have nothing to read. During provisioning it has no transcript, and the remote messages endpoint answers 404 until that process finishes. Deletion is a different case, because deleted sessions are not returned at all. To recognize a session that is still provisioning, check its `status`: it reads `pending` instead of `active`, `paused`, `archived` or `failed`.